One edited history, sent to Claude Opus 5.6 in two ways, can give two different results. Sent directly to the Messages API, it comes back by default as a "bound to a different conversation" 400 error. Submitted as a Message Batches item, it raises no error by default, though the API can remove the thinking blocks that didn't pass. Both cases are failures of the same test, the prefix check, which looks for changes to `system`, `tools` or messages that precede a resent thinking block.